Workload Identity Federation (WIF), which lets workloads authenticate to the Claude Platform without static API keys, works with any identity provider that is OIDC-compliant. Its coverage extends to every Claude API endpoint. That remains true when the endpoints are reached through Anthropic's first-party SDKs or through Claude Code. Anthropic described this scope when WIF became generally available on June 17, 2026.